**Q: In a memo drafted with the ic-memo skill, where does the line fall between the part about the business and the part about its market? I never know where competitors or regulation should go.**

The ic-memo skill in Anthropic's anthropics/financial-services repository splits this across two sections of the investment committee memo. Company Overview, at 1-2 pages, holds the business description and products/services, the customer base and go-to-market, competitive positioning, and the management team. Industry & Market, at 1 page, holds market size and growth, the competitive landscape, secular trends or tailwinds, and the regulatory environment.

Competition therefore shows up in both: competitive positioning under Company Overview and competitive landscape under Industry & Market. Regulation goes in Industry & Market.